# Troubleshooting: "You need access" on a shared Claude chat

**Symptom:** You click the link in an email inviting you to view someone's Claude chat, and the page says "You need access."

**Background:** An invite email shows the sharer's name and the chat title, and its link opens for one address only: the one the sharer typed in. To view the chat, you click the link and sign in with the address that received the invite.

**Cause 1: You are signed in to a different account.** Check which account is active. The "You need access" page displays your current account so that you can switch to the invited one.

**Cause 2: You signed up under another email.** People without a Claude account can be invited. The invite leads to a sign-up page with the invited address already filled in, a free account is sufficient, and finishing sign-up takes you to the chat. The address has to match exactly, though. Choosing Google or Apple sign-in with a different email produces the "You need access" message.

**Related problem: The email was forwarded to you.** An invite passed along by its original recipient won't open for you, and that recipient can't extend it. Ask the person who shared the chat to add your address.

**Not the cause: your device.** A chat that has been shared with you opens on any device. The platform restriction applies to the sender, who has to use claude.ai on the web because sharing with specific people isn't in the mobile app yet. The sender can be on any plan: Free, Pro, Max, Ultra, Team or Enterprise.